**How to draft Section 4.1, Overall Design**

These steps follow FDA-Clinical-Protocol-Template.md, the NIH/FDA template for Phase 2 and 3 trials that is included with the clinical-trial-protocol skill in Anthropic's anthropics/healthcare GitHub repository.

1. Leave the space directly under heading 4, Study Design, empty. The template takes no text there; content belongs under subheadings such as 4.1 Overall Design, 4.2 Scientific Rationale for Study Design and 4.3 Justification for Dose.

2. Keep the Protocol Synopsis (section 1.1) and Protocol Schema (section 1.2) in view. The design description should be consistent with both. The template's opening point in 4.1 is that the scientific integrity of the trial and the credibility of its data depend substantially on the design.

3. State the hypothesis and the phase of the trial.

4. Describe the type of design. The template's examples are randomized, placebo-controlled, double-blinded, parallel design, open-label, dose escalation, dose-ranging, adaptive, cluster randomized, group sequential, multi-regional, and superiority or non-inferiority.

5. Describe the methods to be used to minimize bias.

6. Give the number of study groups/arms, the duration of the study intervention, and whether the trial is single site or multi-site.

7. Name the study intervention(s) and any sub-studies included in the protocol.

8. Send detail to its home elsewhere in the protocol. Dose escalation or dose-ranging details belong in Section 6.1.2, Dosing and Administration. If an interim analysis is planned, note it and refer to Section 9.4.6, Planned Interim Analysis. If the study includes stratifications, identify them (for example sex, race/ethnicity, age or dose) and refer to Section 9.4.7, Sub-Group Analyses.